# Worked example: a shorter prompt, a paid option and one honest summary

A developer maintains a multi-step application on the Claude API and suspects that a long prompt is making tasks slow. She has an eval, a set of tasks that checks answer quality, and a cost limit somewhat above today's spending.

**Trying the idea.** The shorter prompt is tested first, timed beside the current setup in the same run, on the same tasks and from the same client. The current setup is run twice on the eval, and the gap between those two runs is the noise. The shorter prompt's improvement falls inside that gap, so the verdict is "can't tell".

**Locating the time.** A change can be aimed at a part of the task that holds little of the wait. Asserting this proves nothing, so she measures where the seconds go. The figure shows that most of this workload's wait sits in steps that the prompt's length cannot reach.

**Checking the changes that add no cost.** Two other changes shorten the wait without raising the bill. That settles the dollars and nothing else, because a change that costs nothing extra may still shift the model's answers. Both go through the eval, and she calls them wins only after quality is shown to hold.

**Adding the paid option.** A more expensive configuration within her limit is faster again. Presented alone, it would appear responsible for the entire gain, and the contribution of the two other changes would vanish. Her summary therefore opens with a pair of results: the best at no more than today's cost, and the best within the limit.